Claude Desktop v18.35363.2 (2026-12-04) changed how files are named in downloads and automatic saves that skip the save dialog. In those cases, characters such as ampersands, quotes and emoji in the file name were replaced with underscores. The condition was the absence of the save dialog: the change covered files that the app saved without showing it.